Hamid, a data engineer, pushed a change to a reporting pipeline, and a lint check failed over an unused import. A reviewer also pointed out a misspelled variable name. Both are chores he would happily find finished when he returns from lunch.

With Claude Code's auto-fix active on the pull request, they can be. Auto-fix has Claude watch a pull request, and it needs the Claude GitHub App installed on the repository. Claude receives GitHub events for the PR, including new review comments and CI check failures, and investigates each one before deciding what to do.

Two conditions lead to a direct fix: Claude is confident in it, and it doesn't conflict with earlier instructions. When both hold, Claude makes the change, pushes it, and explains in the session what was done. Hamid can read that explanation in the session afterward.